**Keeping a skill's description out of context in Claude Code**

Skill descriptions normally take up a little of Claude's context on each request. You can remove that cost for a given skill in either of two ways. When someone else wrote the skill, leave its file alone and use the `skillOverrides` setting in Claude Code's settings. When you are editing the skill's own file, put the following in its frontmatter:

```yaml
disable-model-invocation: true
```

With that field set, nothing from the skill loads until you invoke it.